**Q: Running in `auto` mode, my `always_ask` tool went through and `canUseTool` never fired. How do I force the callback?**

Set `destructiveHint: true` in the tool's annotations. In the TypeScript Agent SDK's `auto` permission mode, the auto mode classifier reviews calls to an in-process MCP tool whose policy is `always_ask`, and it can allow them before your callback is reached. The annotation makes Claude's calls reach `canUseTool`:

```typescript
const deleteRecord = tool(
  "delete_record",
  "Delete a customer record by ID",
  { id: z.string() },
  async ({ id }) => ({ content: [{ type: "text", text: `Deleted record ${id}` }] }),
  { annotations: { destructiveHint: true } }
);
```

Write the value explicitly, because Claude Code reads an unset `destructiveHint` as `false` for these calls. Tool policies need Agent SDK v0.3.301 or later and Claude Code v2.1.301 or later.